An interior-design app's styling assistant pulls live supplier catalogues through MCP servers. For a "use what I already own" mode, one conversation should have no catalogue access. The developer empties the server list and receives a 400.

In Claude Managed Agents, the agent's `tools` contain `mcp_toolset` entries that reference those servers. Clearing `mcp_servers` alone is rejected while such entries remain in the session's effective `tools`. The solution is two overrides in one `agent_with_overrides` request, the form that changes configuration for a single session. In Python:

```python
session = client.beta.sessions.create(
    agent={
        "type": "agent_with_overrides",
        "id": agent.id,
        "tools": tools_without_catalogue_toolsets,
        "mcp_servers": [],
    },
    environment_id=environment_id,
)
```

Here `tools_without_catalogue_toolsets` is the agent's tool list minus the `mcp_toolset` entries for those servers. It replaces the agent's list in full, so all other needed tools stay in it. The stored agent keeps its servers for normal sessions.